The `github-actions` federation issuer registers GitHub's token issuer with Anthropic for Workload Identity Federation. Its definition, whether typed into the Claude Console wizard or sent to the Admin API, is short:

```json
{
  "name": "github-actions",
  "issuer_url": "https://token.actions.githubusercontent.com",
  "jwks": { "type": "discovery" }
}
```

The `jwks` type is `discovery` because GitHub makes its OIDC discovery document and its JWKS (JSON Web Key Set) publicly available. When GitHub rotates those keys, Anthropic refreshes them automatically.